**Briefing: the ten tools in the Fingerprint connector for Claude**

The Fingerprint MCP Server is a Claude marketplace connector that joins Claude to Fingerprint's device intelligence platform for fraud prevention. It provides ten tools, grouped below by the subject that appears in each tool's name.

| Subject in the name | Tools | Count |
|---|---|---|
| API keys | `create_api_key`, `get_api_key`, `list_api_keys`, `update_api_key` | 4 |
| Environments | `create_environment`, `list_environments`, `update_environment` | 3 |
| Events | `get_event`, `search_events` | 2 |
| Time | `get_current_time` | 1 |

Five verbs begin the tool names: create, get, list, search and update. API keys have create, get, list and update tools, while environments have create, list and update tools.

**Who it is for.** The server is aimed at fraud analysts, developers and security teams. Fingerprint's listing claims that it helps them investigate suspicious activity and understand traffic patterns more quickly.

**What developers get.** Besides investigation, the connector supports building with Fingerprint and integrating it into an application. A developer can receive guidance on setup, configuration and best practices without leaving the conversation with Claude.

**What a user does first.** The starting step is to connect a Fingerprint account. Anyone who does not yet have one can register for free at fingerprint.com.